Before a web app can start a camera or respond to session events, four things must happen in a fixed order: a client is created, the SDK is initialized, the session is joined, and the media stream is retrieved. That strict sequence is the lifecycle of the Zoom Video SDK for Web as described in its architecture guide, which ships in the video-sdk skill of the partner-built Zoom plugin (knowledge-work-plugins, Anthropic's GitHub repository).

```javascript
const client = ZoomVideo.createClient();
await client.init('en-US', 'Global', { patchJsMedia: true });
await client.join(topic, signature, userName, password);
const stream = client.getMediaStream();
await stream.startVideo();
```